Open-source maintainer Chidi ships a helper plugin called `lint-rules`, which other Claude Code plugins depend on. He tags releases in git with bare version numbers. A user writes that a plugin needing his helper reports a message ending like this:

```text
... has no git tag satisfying <range>
```

Chidi is sure he released a version in that range, so the complaint looks wrong at first. The explanation is the tag name. This Claude Code dependency error means the dependency's repository has no `<name>--v*` tag in the range: the plugin's name, two hyphens, a `v`, then the version. For his helper, the tags must match `lint-rules--v*`.

There are two ways to resolve it. Check that the upstream repository tags its releases with that convention, which in this case is Chidi's job. Alternatively, relax the range that the depending plugin declares.